Retrieval augmented generation (RAG) supplies a language model with external information fetched at runtime, but it does not require the model to do the fetching. The model itself does not necessarily retrieve the data. It can, however, when it is set up with tool use and a retrieval function. This description of RAG applies generally and is not unique to Claude.